**Briefing for marketers: what to expect from a marketing-claims-review**

Marketing teams are among the intended users of the product-legal plugin in Anthropic's claude-for-legal GitHub repository, mainly for claims review before copy ships. The skill involved is marketing-claims-review, and its outputs are drafts for attorney review.

*Your voice stays yours.* The skill does not write the marketing. It repairs what is wrong with existing copy, and the rewrites it suggests are meant to keep the energy of the original. In the skill's words, "the marketer owns the voice."

*Proof still has to come from your company.* The review does not substantiate anything. It names the claims that need supporting evidence and says who has the data, for example a PM, the data team or engineering.

*Some content draws extra research.* Certain fact patterns, which the skill calls disclosure overlays, put copy under an additional disclosure regime. Two of them are covered here.

Influencer content is the first. The skill has Claude research the tagging, clarity and conspicuousness requirements that currently apply, and it ties that research to the channel used and the audience reached.

Atypical results are the second, listed in the skill alongside the phrase "Results may vary". When the results shown in the copy aren't representative, Claude is directed to research two questions: whether a disclosure is required at all, and what form it must take if so. The skill leaves both answers to that research and does not state them in advance.